**Which part of a cited Claude answer is the real quote from my PDF: the block's text or cited_text?**

The quote is `cited_text`. In a Claude API response with citations enabled, the `text` of a content block is Claude's own wording, and the `cited_text` inside its citation is the document's wording.

The Claude Cookbook's Citations notebook, which uses `claude-sonnet-5-5`, shows the difference with Amazon's 2023 shareholder letter. The answer lists segment revenue as bullets, starting with "- North America revenue increased 12% YoY from $316B to $353B". The attached citation quotes the letter's single sentence, which opens "By segment, North\r\nAmerica revenue increased 12% YoY from $316B to $353B, International revenue grew 11% YoY".

To locate or highlight the passage in the PDF, search for `cited_text`, because the block's text may be rephrased or reformatted.